`matter.md` is the file that describes a single matter in the matter-workspace skill of Anthropic's corporate-legal plugin (claude-for-legal repository). Its template opens with a work-product header that differs by the user's role, following the plugin config's `## Outputs` and `## Who's using this` in the practice-level CLAUDE.md. Four fields come next:

```markdown
**Slug:** [slug]
**Opened:** [YYYY-MM-DD]
**Status:** active
**Confidentiality:** [standard / heightened / clean-team]
```

Six sections follow: Parties, Matter type, Key facts (2–5 sentences), Matter-specific overrides, Related matters and Notes on confidentiality.